**What you can learn from a citation into a PDF**

Tracing a claim back to a PDF raises three questions: what does the passage say, which document holds it, and where in that document is it? With citations enabled in the Claude API, each citation answers all three. The wording is in `cited_text`. The document is identified by `document_index` and `document_title`. The location is given by `start_page_number` and `end_page_number`, which apply to PDFs, since plain text sources use character positions instead.